Imagine that someone modifies a Claude API environment directly, leaving its YAML file untouched. The next run can spot this by comparing the `updated_at` timestamp it saved earlier, which is kept in `stamp`. Had the resource been an agent or a skill, the check would set the recorded version against the current version instead. A change to the file itself is found through `hash`, a fingerprint of the last thing sent. All of these values live in `claude-lock.json`, maintained by `ant apply` (`ant` CLI 1.30.0 or later).